**Handing a `TracerProvider` object to the Claude client in PHP**

*I tried `new Client(openTelemetry: $tracerProvider)` from memory and then got unsure. What's the right way to say "use this provider"?*

Wrap it in an array. The Anthropic PHP SDK reads a specific OpenTelemetry tracer provider (the object that tracers and their spans come from) under the `tracerProvider` key of the constructor's `openTelemetry` options:

```php
use Anthropic\Client;

$client = new Client(openTelemetry: ['tracerProvider' => $tracerProvider]);
```

The key is written in camelCase, exactly `tracerProvider`, and it sits at the top level of the `openTelemetry` array. Other tracing options go beside it, for instance the `traces` key:

```php
$client = new Client(
    openTelemetry: ['tracerProvider' => $tracerProvider, 'traces' => ['contentMode' => 'content']],
);
```

Either version points that client at the provider you supplied.